App Attest, as used by iOS and macOS apps that call Claude, was extended to additional models on January 5, 2027. Apps that use it became able to call Claude Opus 5.6 and Claude Fable models. A condition comes with that access: these models require 30-day data retention. A developer whose app uses one of them should check the app's App Store privacy details.